The `pareto_plot` function in the Claude Cookbook notebook "Cost Optimization on the Claude API" (August 9, 2026) finds the cost-versus-quality Pareto frontier in Python. For each agent configuration it averages the pass count over trials as `m` and the cost per 10,000 tasks as `c`. It then walks the points cheapest first and sets `front` only when a point beats the best mean pass seen so far:

```python
best = -1
for p in sorted(pts, key=lambda p: p["c"]):
    p["front"], best = p["m"] > best, max(best, p["m"])
```